**Block reads outside workspace folders** is a Claude for Government setting for Code sessions, where members use Claude Code inside Claude Desktop. When on, it stops Claude's file tools from reading files outside the session's project folder and any folders listed in **Allowed workspace folders**. Its effect on the shell commands Claude runs differs by operating system. The setting is off by default and applies to Claude Desktop 1.46388.1 or later.